# Checklist: what travels with an `ant` request besides the flags

The visible command line is not the whole of what `ant`, the Claude API's CLI, sends. Go through these three checks before running a command in an unfamiliar setup.

**1. Who wrote the stdin document?** A stdin document is a JSON or YAML request body passed on standard input. Suppose a colleague's template contains this line:

```yaml
system: "@./notes.txt"
```

`ant` expands that reference: it reads `notes.txt` and sends the contents as part of the request. The path could name any file that your account can read. Accept such a document only from an origin you trust as fully as commands you type yourself.

**2. Which header carries the key?** By default it is `Authorization`. Some proxies and gateways require `X-Api-Key` instead. The way to meet that is to put `X-Api-Key: <key>` on its own line in `ANTHROPIC_CUSTOM_HEADERS`, the environment variable for extra HTTP headers. Confirm afterward that `ANTHROPIC_API_KEY` and `ANTHROPIC_AUTH_TOKEN` are both unset, because otherwise the CLI also sends `Authorization`. The variable needs the latest `ant` version and is ignored on Claude Models on Google Cloud (Anthropic managed). With `--profile`, its `X-Api-Key` line is ignored unless a key or token is piped to the command.

**3. Was `ANTHROPIC_CUSTOM_HEADERS` exported?** The variable is not read by `ant` alone. Once it is exported, other programs in that terminal that read it attach the same headers to their own requests. Claude Code is one such program, and so are programs that use the SDK. An exported `X-Api-Key` line or gateway header is therefore visible to them too.